**Publishing one fixed piece of data**

Lena, a backend engineer at a bike-rental startup, wants her app's current settings available at one unchanging address so the host can load them into a Claude conversation. The Model Context Protocol (MCP) answer is a static resource. In the TypeScript SDK, `server.registerResource` takes a name, a URI, metadata (`name`, `description`, `mimeType`) and an async handler that receives `uri` and returns `contents`:

```typescript
server.registerResource(
  "config",
  "config://app/settings",
  { name: "App Settings", description: "Current configuration", mimeType: "application/json" },
  async (uri) => ({
    contents: [{ uri: uri.href, mimeType: "application/json", text: JSON.stringify(config) }],
  }),
);
```

If Lena works in Python with fastmcp, she decorates a function that returns a string:

```python
@mcp.resource("config://app/settings")
def get_settings() -> str:
    """Current application configuration."""
    return json.dumps(config)
```

Both forms appear in the `resources-and-prompts.md` reference of Anthropic's `build-mcp-server` skill.